A risk manager at a regional bank hears from a peer that some lenders now hand their routine application checks to software, and she wants to know who builds such tools and what runs underneath them. One example is Inscribe, a small financial services company based in North America. Anthropic's customer case study describes Inscribe's product as a set of AI Risk Agents, which are automated tools that take on parts of a risk team's work for banks and fintechs. The agents cover three jobs: fraud detection, document verification, and risk analysis. Inscribe powers them with Claude, Anthropic's AI model, and the case study lists the Claude Platform as the product it uses.